Helm and Docker Compose identify an install differently when an administrator prints the certificate authority (CA) fingerprint for a Claude Enterprise MCP tunnel. On Helm, use the install's own name together with its own cluster context. On Docker Compose, use the install's own deployment directory. The printed fingerprints are then compared with **Certificates** on the tunnel's page.